**Q: When the Claude marketplace's Code Review plugin flags a problem, how do I find the code it's talking about? I'm new to this and don't want to hunt through files.**

The comment takes you there. Comments posted by the Code Review plugin include direct GitHub links, and those links contain full SHA hashes (the identifiers Git gives to commits) together with line number ranges. The hash identifies the commit and the range marks the lines, so following the link lets you navigate to the exact code in question.